**We need to run 250,000 very short classification prompts through Claude. They're tiny, so can they all go in one batch?**

Not in one. A single Message Batch in the Message Batches API has two caps: 100,000 Message requests and 256 MB of data. Whichever you reach first is the one that applies, so small requests don't get you past the count limit.

With 250,000 prompts you need at least three batches, for example 100,000, 100,000 and 50,000. Check the size of each as well, because a batch must also stay within 256 MB. With tiny prompts the request count is the cap you are likely to hit, while large requests can reach 256 MB well before 100,000.